**Sending mod state to a backdrop shader**

A backdrop light that switches from blue to orange needs a number that travels from the Claude Code mod's hooks to the GPU code. Up to eight such numbers are possible per shader file, and each is declared there with a minimum and maximum. Changing the variable in the hook is not enough: the mod must request a redraw with `$.ui.invalidate('ui.render')` to deliver it. The declaration is `values({ warm: [0, 1] })`, matched by the `Shader` element's `values` prop, in the Desktop app's Code tab on Claude Code v2.1.326 or later.

```javascript
warm = 1 - warm
$.ui.invalidate('ui.render') // the render hook passes values: { warm }
```